Each `user_profile.program_status_updated` webhook event works as a prompt to fetch fresh data about an Enterprise Frontier Safeguards (EFS) customer. The platform's handler takes the ID in `data.user_profile_id`, retrieves that user profile, and acts on its `programs.efs` (C#, Go: `Programs.Efs`) the same way it would in a scheduled approval check. The status it reads can be newer than the event that triggered the call. If the retrieval returns a 404 error, the user profile was deleted.